A ticket-resale marketplace calls Claude through Amazon Bedrock's Converse interface and wants long event-guide drafts to pick up where they paused. The engineer needs to know whether the current integration can stay as it is.

It can't. On Amazon Bedrock (bedrock-runtime), Resumable Messages is in beta through InvokeModel only, not Converse, so those calls would have to move to InvokeModel. AWS GovCloud is excluded too: the feature isn't available there on either Amazon Bedrock or Amazon Bedrock (bedrock-runtime).

Resumable Messages is also in beta on these platforms:

- Claude API
- Amazon Bedrock, outside AWS GovCloud
- Claude Platform on AWS
- Claude Models on Google Cloud (Anthropic managed)
- Claude Models on Google Cloud (Google managed)
- Microsoft Foundry